Building a year-end summary for 2026, an analyst finds that the totals for files moved through connectors look tiny, and that the same columns go empty when she narrows the request to one chat project.

Both symptoms follow from how `connector_file_download_count` and `connector_file_upload_count` work in the Claude API's beta List User Activity endpoint, `GET /v1/organizations/analytics/users`, which requires a Claude Enterprise plan and an API key with the `read:analytics` scope. The two fields are counted from 2026-12-14, so a date range that starts earlier covers only the days since.

Each is null in four cases: the organization has a customer-managed encryption key, the row is filtered by project, no covered day was measured, or the value cannot be read for the request. She should drop the `project_id` filter for these columns, note the start date in her summary, and keep null separate from zero.